**`Content` of a custom tool result (Go SDK, Claude Managed Agents, beta)**

`Content` on `anthropic.BetaManagedAgentsUserCustomToolResultEventParams` holds what your application's custom tool produced. Its type is a slice of `anthropic.BetaManagedAgentsUserCustomToolResultEventParamsContentUnion`, so a bare string cannot be assigned to it. For a text result, an element sets `OfText` to a pointer to `anthropic.BetaManagedAgentsTextBlockParam`, and the `Text` field of that struct contains the string.

```go
content := []anthropic.BetaManagedAgentsUserCustomToolResultEventParamsContentUnion{{
    OfText: &anthropic.BetaManagedAgentsTextBlockParam{Text: "All 42 tests passed."},
}}
```